A Mac that runs Claude Code agents can fill its disk, and one plugin in the Claude marketplace is aimed at preventing that. It pairs a daily LaunchAgent with an MCP server to keep the disk from filling up on such a machine. The plugin is called MSApps Mac Agent Hygiene.